A student, staff member or administrator who tries to set up a law school clinic's plugin context gets stopped at the role question. Claude is instructed to halt and say that the supervising attorney, who will be accountable for the work, has to run `/legal-clinic:cold-start-interview`. That attorney needs a license and has to be supervising students under the student practice rule of the jurisdiction. Semester onboarding for students goes through `/legal-clinic:ramp` instead. This role gate is part of the `cold-start-interview` skill in the `legal-clinic` plugin, in Anthropic's anthropics/claude-for-legal repository.